**After `agents->create` returns in PHP, am I supposed to hang on to something, or does the agent vanish when my script exits?**

The agent stays. In Claude Managed Agents, an agent (the object that holds the model, system prompt and tools) is persistent: you create it once and refer to it by ID afterwards. Save `$agent->id` from the `$client->beta->agents->create` response somewhere your application can read later, then hand that same value to every `$client->beta->sessions->create` call.

```php
// $agentId holds the $agent->id you saved earlier;
// $environmentId holds a saved environment ID
$session = $client->beta->sessions->create(
    agent: $agentId,
    environmentID: $environmentId,
    title: 'Nightly report',
);
```

Tomorrow's sessions reuse the same ID as today's. Keep the create call in setup, out of the code that serves requests.